**FAQ: counting silence and sending reminders in a Claude API tool loop**

These answers concern a Python agent that uses the beta `thinking-display-updates-2026-08-18` for progress updates and nudges a silent Claude with turn-scoped system messages (role `system`, `"clear_at": "next_user_message"`), instructions that expire at the next user message. Its requests also list the beta `mid-conversation-system-clear-at-2026-08-21`.

**What makes a step silent?**
A response is silent when the user saw nothing from it. If it holds a `text` block with non-empty `text`, or a `thinking` block with non-empty `thinking`, Claude has spoken. A response with only `tool_use` blocks and empty text is quiet.

**What happens to the counters?**
Speaking clears both the quiet-step count and the reminder count; silence adds one to the first.

```python
if spoke:
    quiet_steps = reminders = 0
else:
    quiet_steps += 1
```

**Does the thinking `display` value matter?**
It does. With `thinking={"type": "adaptive", "display": "updates"}`, each `thinking` block carrying text is a progress update fit to print. Under `"omitted"`, all thinking blocks come back empty, so the count of silent steps would be wrong.

**Why not remind indefinitely?**
When a turn stays quiet, stop after two or three reminders. Claude Sonnet 5.5 can interpret frequent text placed after tool results as a prompt injection.

**Should old reminders be stripped from the history?**
No. Leave each one in `messages`. The prompt cache continues to match that way, and thinking blocks produced afterward remain valid.